**Our MCP group was already active when the Working Group and Interest Group rules arrived. Did we have to change how we ran things?**

Not in any major way. SEP-1302, created on 2025-08-05 to formalize these two group types in Model Context Protocol (MCP) governance, suggested no significant change to the daily work of existing groups. Its reasoning was that an active group would easily satisfy the expectations set for Working Groups (which produce deliverables) and Interest Groups (which hold discussions) simply by carrying on as it had been. The SEP also laid out a suggested migration path covering all the existing groups. It is Final and kept as a historical record, so changes made afterward do not appear in it.